**`client.beta().user_profiles().eligibility_lists()` in the Anthropic Rust SDK**

`client.beta().user_profiles().eligibility_lists()` is a beta client of the Anthropic Rust SDK with three methods. `retrieve(EligibilityListRetrieveParams)` sends `GET /v1/user_profiles/eligibility_lists/{eligibility_list_id}` and returns `BetaEligibilityList`. `list(EligibilityListListParams)` sends `GET /v1/user_profiles/eligibility_lists` and returns `Page<BetaEligibilityList>`. `download(EligibilityListDownloadParams)` sends `GET /v1/user_profiles/eligibility_lists/{eligibility_list_id}/content` and returns `ByteStream`. Although the client is nested under user profiles, none of its paths contains a `user_profile_id`.

```rust
// params: EligibilityListRetrieveParams
client.beta().user_profiles().eligibility_lists().retrieve(params).await
// returns BetaEligibilityList
```